Organization-level changes to the Mobile app restriction setting are recorded on Claude Enterprise plans in two places. Audit logs use four events:

```
org_public_mobile_apps_enabled
org_public_mobile_apps_disabled
org_managed_mobile_apps_enabled
org_managed_mobile_apps_disabled
```

The Compliance API records the change as `claude_organization_settings_updated`. The setting controls whether members can use Claude Mobile apps and mobile browsers with their work account, and individual blocked attempts aren't logged.